Same accuracy, smaller bill: Anthropic recorded that result for Claude Sonnet 5 when it measured a support-desk workload migrating from Claude Sonnet 4.6. The measure was cost per ticket. The saving came from checking the existing prompts for wording that had been written for another model and editing it, a step known as a prompt audit against the current model.